**Avoiding manual legwork when researching target companies**

*I've been running lots of separate searches on each employer and stitching the notes into one document by hand. Can Claude do that assembling for me?*

Yes, that is the job of Claude's Research feature. Instead of you piecing the information together yourself, Research searches across your tools and the web and returns the findings as a thorough report with source citations. It is the feature to use when you want to study target roles and companies in depth as part of a career plan.

Enable it from the (+) menu in the chat bar, then name the roles or employers you want analyzed. Keep Web Search for the occasions when a single quick, specific answer is enough, such as one detail about a target company.